Students paste article links into Beatriz's study app and Claude reads the pages. She wants each summary to show which address was read and when, and has been stamping it with her server's clock.

The Claude Messages API has fields for both. A `web_fetch_tool_result` block's `content` is either a `web_fetch_tool_result_error` or a `web_fetch_result`, so Beatriz checks `type` first. A `web_fetch_result` holds the fetched content as a document block, the fetched `url`, and `retrieved_at`, an ISO 8601 timestamp of when the content was retrieved. Since `retrieved_at` is optional and may be null, her display code handles its absence.

```json
{
  "type": "web_fetch_tool_result",
  "tool_use_id": "srvtoolu_def456",
  "content": {
    "type": "web_fetch_result",
    "url": "https://example.com/article",
    "retrieved_at": "2026-03-02T10:15:00Z",
    "content": {
      "type": "document",
      "source": {"type": "text", "media_type": "text/plain", "data": "Article text"}
    }
  }
}
```